Dana administers Okta for a retail chain and is budgeting a rollout in which store analysts use AI tools connected to Model Context Protocol (MCP) servers through their work login. She needs to know whether the existing single sign-on subscription is enough.

Okta supports the MCP Enterprise-Managed Authorization extension through Cross App Access (XAA). It is rated Available, a production release with no pre-release label, both for issuing ID-JAGs (Identity Assertion JWT Authorization Grants, which an MCP client exchanges for an access token) and for accepting them.

Issuing is included in Okta SSO for Identity Engine orgs, with a cap of 250 ID-JAGs per user per resource app per month. Higher volume requires Okta for AI Agents. Dana therefore estimates monthly ID-JAG requests for each analyst and each resource app separately, and she budgets for Okta for AI Agents if any pairing would exceed 250.